**Q: Why does the doc-coauthoring workflow spend a whole stage on questions and background before any drafting starts?**

Stage 1 of Anthropic's doc-coauthoring skill (in the anthropics/skills GitHub repository) is called Context Gathering, and the skill states its goal this way: "Close the gap between what the user knows and what Claude knows, enabling smart guidance later." The user arrives knowing the project, and that knowledge has to be passed to Claude. During this stage the user provides all relevant context while Claude asks clarifying questions. The later guidance comes in the stages that follow, starting with Refinement & Structure, where each section of the document is built through brainstorming and editing.